**Q: My account briefing has no CRM & Ownership part at all. Something must have broken, surely?**

A missing part is expected when there was no data for it. The Common Room plugin's account-research skill tells Claude to include only the parts of the briefing for which Common Room returned data and to omit the rest. CRM & Ownership, which covers owner, opp stage and ARR, appears only if CRM fields were returned.

This goes along with a stricter rule in the skill: "Every fact must come from a tool call." Scores, Signal Highlights, Top Contacts and RoomieAI Research are conditional in the same way, each depending on its data being returned.